**Q: What do I pass to `ant beta:sessions create`, and which part of the response do I need to hold on to?**

To start a Claude Managed Agents session, put the agent ID in `--agent`, the environment ID in `--environment-id`, and a label in `--title`:

```bash
ant beta:sessions create \
  --agent agent_011CYm1BLqPXpQRk5khsSXrs \
  --environment-id env_01595EKxaaTTGwwY3kyXdtbs \
  --title "Summarization task"
```

Note the naming: the agent flag is `--agent`, while the environment flag ends in `-id`. From the output, keep the session `id`, a value such as `session_01JZCh78XvmxJjiXVy3oSi7K`. The later `ant beta:sessions:events` commands, including `send` and `list`, take it as `--session-id`. The agent and the environment must exist before you run this.